**Q: I assumed Claude through the API could only answer from what it was trained on. My app needs current information, so is there anything built in?**

There is. The Claude API has a web search tool, launched on May 7, 2025, that lets Claude access up-to-date information from the web. It fits an app whose users ask about recent events or other facts that change.

A separate tool handles a related need. The web fetch tool, launched in beta on September 10, 2025, lets Claude retrieve the full content of specified webpages and PDF documents. Choose web search when Claude needs current information from the web, and web fetch when there are particular pages to read.